A tennis club's court-booking bot asks Claude to print a line such as "LOOKUP: city" whenever it needs a forecast, then scans each reply for that pattern.

The Claude Messages API has a structured place for this: the top-level `tools` array of the request. Each entry gives the function a `name`, a `description` of what it does, and an `input_schema` that spells out its arguments. The schema has `"type": "object"`, lists the arguments under `properties`, and names the mandatory ones under `required`.

```json
{
  "model": "claude-opus-5-6",
  "max_tokens": 4096,
  "tools": [
    {
      "name": "get_weather",
      "description": "Get the weather forecast for a city.",
      "input_schema": {
        "type": "object",
        "properties": { "city": { "type": "string" } },
        "required": ["city"]
      }
    }
  ],
  "messages": [{ "role": "user", "content": "What should I pack for Lands End today?" }]
}
```

A call then arrives as a `tool_use` block, which replaces the text scanning.